**Lab exercise: find the bug in a spend report**

*Setup.* A chat service uses on-demand compaction, a Claude Messages API beta enabled by the `compact-2026-09-04` header. When the history grows long, the service sends it with this parameter and receives one signed `compaction` block holding a summary:

```json
{ "compaction": { "type": "summarize" } }
```

The service's report adds the top-level `input_tokens` and `output_tokens` of every response. Finance says the total is too low.

*Task 1: explain the gap.* A compaction response contains no reply, so both top-level fields read zero. The summarization call was still billed, and it counted against rate limits as any request does. Its tokens appear in `usage.iterations`, in the `compaction` entry. The fix is to total the entries of `usage.iterations` and stop relying on the top-level fields.

*Task 2: check a proposed surcharge.* A colleague wants to book a compaction fee on each later turn, since each one resends the block. Reject the change: returning the block in `messages` adds no compaction cost.

*Task 3: add caching.* Setting `cache_control` on the block puts a cache breakpoint after the summary. With prompt caching, `input_tokens` covers only what follows the last breakpoint, so a size estimate for the next request must also add `cache_read_input_tokens` and `cache_creation_input_tokens`.

*Task 4: try the token counting endpoint.* Sending it the same messages estimates their size, and it ignores `compaction` if the parameter is present. One exception exists. With `compaction` set and a `tool_result` block whose `status` is `"running"` in `messages`, token counting returns the 400 error that a compaction request would get.